**Thinking titles run fine for us on the Claude API, but Claude Sonnet 4.6 on Bedrock's `bedrock-runtime` endpoint returns 400. Is Bedrock unsupported?**

Bedrock is supported. Thinking titles, the short status lines streamed while Claude thinks, are in beta on the Claude API, Amazon Bedrock (the `bedrock-runtime` endpoint included), Claude Platform on AWS, Claude Models on Google Cloud in both the Anthropic-managed and Google-managed forms, and Microsoft Foundry.

Your error matches a known exception. On `bedrock-runtime`, Claude 4.6 and earlier models, a group that includes Claude Sonnet 4.6, might reject the `thinking-display-titles-2026-12-01` beta header with a 400 error. When that happens, remove the header and set `thinking.display` to another value, since `"titles"` without the header also returns a 400.